**Telling a 400 from a 404 on preview streams**

*I'm adding error messages to our client for Claude Managed Agents event deltas. What should each status tell the developer?*

The two codes point at different parts of the request for this beta feature, which previews response text while the model generates it.

| Status | Meaning |
| --- | --- |
| 400 naming `event_deltas` | Only `agent.message` and `agent.thinking` are accepted values. |
| 404 on the stream URL | The path is wrong, an ID is wrong, or the request has no managed-agents beta header at all. |

For the 404, suggest checking all three causes. The required header value is `managed-agents-2026-04-01`. A thread stream's path ends in `/threads/{thread_id}/stream`, and `/threads/{thread_id}/events/stream` is not an endpoint.